Editing a Claude Managed Agents agent does not rewrite the version that already exists. When an update changes something, the platform produces another version, and the earlier one stays as it was. A Ruby SDK session (beta namespace) can name a specific version with `agent: {type: "agent", id: agent.id, version: agent.version}`. This behavior follows from the agent object being immutable per version.